Three bidders remain in the sale of a software business, and they have done their diligence. The managing director running the sale wants real offers now, with contract comments and evidence of funding, and asks what the next letter must request that the first one did not.

That letter is the final bid or second round letter, step 3 of the process-letter skill in the Investment Banking plugin of Anthropic's anthropics/financial-services repository. It adds requirements beyond the first-round indication of interest (IOI). The letter provides the draft purchase agreement (SPA/APA) and requests a markup of it. It requires committed financing letters as detailed financing commitments, where the IOI asked for financing sources and certainty. It specifies what confirmatory diligence is expected on the remaining items. It also sets out the duration and conditions of any exclusivity period.